A design system in Claude is a company's design decisions, written down once in a form that both people and software can reuse. Its job is to teach Claude a brand. After the design system is set up and shared with an organization, the decks, designs and prototypes that the team makes with Claude can start from the brand's colors, type and components. The feature is in beta on Pro, Max, Ultra, Team and Enterprise plans, and the Free plan doesn't include it.